**`meeting_notes_distributed` (Claude API compliance activity)**

`meeting_notes_distributed`, whose object name is `MeetingNotesDistributed`, is an activity type in the compliance feed served by the Claude API at `GET /v1/compliance/activities`. It records that the notes the Claude Meetings assistant took of a meeting were distributed after the meeting, or that they could not be. The record's existence therefore does not prove delivery. Its `outcome` field states whether the notes were sent, with one of four values: `sent`, `not_sent`, `failed` or `unspecified`.

```json
{
  "type": "meeting_notes_distributed",
  "outcome": "sent"
}
```